**File reads and allowed commands don't break a run of blocks**

Three blocks can be treated as consecutive in Claude Code even though other work happened between them. If the auto mode classifier blocks an action, Claude then reads a file or runs a command pre-approved by one of your allow rules, and the classifier blocks again, the two blocks belong to the same run. This way of counting holds in terminal sessions that have the two-minute countdown, the timer announced by `Claude Code will automatically block this request`.